# How to ask your gateway admin to let Claude Code's auto mode checks through

If an LLM gateway that you don't run keeps auto mode's server-side checks from reaching your Claude Code sessions, send the requirements to your company's admin or the gateway provider. A request can cover the impact first and the requirements second.

**Describe the impact.** Auto mode checks actions before they run. When the server's checks are blocked and the API has also stopped accepting Claude Code's fallback classifier requests, most actions that auto mode would check need manual approval or are denied. Terminal users see `Auto mode can't check actions in this session, so this one needs your approval`, and on v2.1.337 or later the VS Code panel and the Desktop Code tab prompt too. Non-interactive sessions stay in auto mode because the classifier charge notice can't wait for an answer there, and on v2.1.337 or later Claude Code can deny the actions that auto mode would check once the API stops accepting its own classifier requests.

**List the requirements.** Where the upstream accepts the format that the gateway receives, traffic should pass unchanged in both directions:

1. Forward the `anthropic-beta` header and the `safeguards` body field together and unmodified, because they are a pair.
2. On the Amazon Bedrock InvokeModel format, forward the `anthropic_beta` body field instead of that header.
3. Return responses and streaming events with all fields intact and the original tool-use IDs.
4. Preserve `safeguard_results`, so that the checks' results reach Claude Code.